**Duplicate sections in the self-hosted Managed Agents settings file**

A section name should occur only once in the settings file of a self-hosted Claude Managed Agents server. If, for example, someone adds a second `mail` section while setting up risk detection email and one already exists, the contents belong together under a single `mail` section. Combining the duplicates and restarting resolves the error, which the server log reports with the text `a key is written twice`.